**Q: If management's forecast looks far too rosy, does datapack-builder tone it down in the Management Case?**

No. In the datapack-builder skill, from the investment-banking plugin in Anthropic's financial-services repository, the Management Case presents the company's projections as they were provided, under a clear "Management Case" label. Claude is told to extract all management assumptions, document growth rates, margin expansion and capital requirements, and note key drivers and sensitivities. Doubts are raised as flags: the skill tells Claude to flag any "hockey stick" inflections, meaning abrupt upturns in the projections, that require skepticism. Conservative adjustments to the numbers belong in a separate scenario, the risk-adjusted Base Case.